**Choosing a production deployment for self-hosted Claude Managed Agents**

A team that is moving self-hosted Claude Managed Agents into production should not keep the single-machine setup it used during development. That setup, started with Docker Compose, serves plain HTTP and is a development tool. For production, the path Anthropic recommends is a Kubernetes deployment built from the two Helm charts that come with the release.